**Three gaps to fill before Claude can set reminders**

Setting a reminder through Claude raises three needs. Claude has to know the current date and time, date-time addition is something the Claude Academy course describes Claude as not perfect at, and there must be some mechanism that actually sets the reminder. Each need is matched by one Python tool function, meaning a function Claude can call: a current date/time tool, a tool that adds a duration to a date, and a reminder-setting tool. This trio forms the reminder example in Claude Academy's course on Claude with Google Cloud's Vertex AI.